Kilo by Anaconda supports linked billing, a feature that is in beta. It applies when Anthropic bills an organization's Claude Platform organization directly: in that case the customer can link that organization inside Kilo by Anaconda. Once linked, Anthropic bills the customer for the Claude usage that happens in the coding agent.